# Decision guide: how to validate a custom skill for Claude

Listing a skill's ZIP tells you about its layout, not about whether the skill inside is sound. Three options examine the contents of a custom skill, which is a folder built around a `SKILL.md` file with YAML frontmatter.

**To check frontmatter against the Agent Skills specification, use `skills-ref`.** This reference tool is not preinstalled. Clone the `agentskills/agentskills` repository from GitHub and follow the tool's README to install it into a Python virtual environment. The command is on your `PATH` while that environment is active. From the folder that contains the skill directory, run:

```bash
skills-ref validate ./my-skill
```

Success looks like `Valid skill: ./my-skill`. A failing skill gets a list of every problem found, for instance a `name` that differs from the directory name, or a frontmatter field that the specification doesn't define.

**When the skill sits inside a plugin folder, `claude plugin validate` also applies.** Point it at the plugin from your terminal:

```bash
claude plugin validate ./my-plugin
```

It parses the frontmatter of each skill in the plugin and reports any `SKILL.md` whose frontmatter can't be parsed. A plugin that passes produces `✔ Validation passed`.

**To get a review without running either command, ask Claude.** Have Claude review the folder against the Agent Skills specification.

| Option | Target | Passing output |
| :- | :- | :- |
| `skills-ref validate` | A skill directory | `Valid skill: ./my-skill` |
| `claude plugin validate` | A plugin folder | `✔ Validation passed` |
| Asking Claude | The skill folder | Claude's review |